Control over citation boundaries rests with whoever splits the text, in two parts of the Claude API. The developer chooses the text blocks, and citations then refer to those blocks by their index, so reasoning about block size carries over from one part to the other. A passage meant to be cited separately needs its own block in either case. The two mechanisms that share this model are `search_result` content blocks, used for RAG (Retrieval-Augmented Generation) content, and custom content documents in the Citations feature.